**The `claude_code.interaction` span**

`claude_code.interaction` is the root span in Claude Code's beta traces, opened by a user prompt that starts a turn. Its children record the work of that turn: `claude_code.llm_request` for API calls, `claude_code.tool` for tool calls, and `claude_code.hook` for hook executions. The hook span has an extra condition, since it requires detailed beta tracing. In Agent SDK and `claude -p` sessions with `TRACEPARENT` set, the interaction span is itself a child of the caller's span.